An External Storage bucket that still shows the status `pending_configuration` can already be given a new display name, or have its display name removed. There is no need to wait for a particular status first, because the Claude API's beta Update External Storage endpoint (`POST /v1/organizations/external_storage/{external_storage_id}`) places no status condition on renaming or clearing a name and works in every status.